An internal-tools developer gets reports that his offboarding script is refused with HTTP 403 when it removes a credential from a Claude Tag Bundle. The script treats every 403 as a bad API key, which sends people looking in the wrong place.

Five different error codes share that status on the Claude API's beta Delete Bundle Credential endpoint (`DELETE /v1/organizations/claude_tag/bundles/{bundle_id}/credentials/{credential_id}`):

- `api_key_scope_missing`
- `claude_tag_credentials_not_enabled`
- `claude_tag_writes_not_enabled`
- `compliance_configuration_restricted`
- `organization_level_scoped_api_key_required`

The code is the value of `error.details.error_code` in the response body, and the script should print it in place of its blanket message. For `claude_tag_credentials_not_enabled`, it can add guidance: Bundle Credentials are not enabled for the organization, and an organization owner can delete the credential in claude.ai. General HTTP errors remain possible as well.